A hardware control panel, a native app, or a proprietary tool with no API is the kind of target that nothing else in the Claude Desktop Code tab can reach. Claude rules out other routes before taking over the screen: your connector for the service, Bash for a shell command, an available Browser pane or Claude in Chrome for browser work, and the iOS Simulator pane for iOS apps. The fallback after all of them, broadest in reach and slowest to run, is computer use.